Moving precisely among the files, classes and methods of a PHP project, and gaining a better grasp of the codebase's structure, are two benefits that a Claude marketplace listing claims for Claude. The listing attributes them to a Claude Code plugin based on the Intelephense language server, and the plugin in question is PHP LSP.